`fast-mode-2026-02-01` is a beta header that fast mode requests may still carry from earlier code. Fast mode on Claude Fable 5.2 works without it: on the Claude API, a Messages API request turns the mode on with `speed: "fast"`. Leaving the header in place does no harm there, because Claude API requests that include it keep working.